When a postdoc hands Professor Okonjo an AI-generated conclusion, her first question is how it got there. Which dataset went in, what came out of the model, and why was the next step chosen? Usually nobody can say, so she repeats the analysis by hand.

ToolUniverse is designed so that every step is inspectable. It is an ecosystem for AI scientists, which are AI agents that carry out scientific work with researchers. They compose end-to-end workflows connecting datasets, models, and analysis pipelines, and they record inputs and outputs before choosing the next action. This follows from its standardized tool use: tools run as local Python functions or as remote services served through MCP.

Her lab can use it with Claude by installing the ToolUniverse desktop extension in the Claude Desktop App.